The MeetGeek MCP Server is intended for developers and organizations. Its Claude marketplace listing says it enables them to integrate two things, meeting data and AI-generated insights, directly into their own internal tools, workflows and applications. Both come from MeetGeek.ai, the AI-powered meeting assistant whose official API the server is built on.